Two skills called `code-review` can coexist in one Claude Managed Agents session. One might come from a mounted GitHub repository, and the other from a second repository or from the agent's attached skills. Neither replaces the other: the agent is given both, each with a separate path. More generally, the Managed Agents beta lets entries in the agent's `skills` array operate side by side with repository skills.